A note-taking service sends a new user off to approve sign-in with Claude. When the person comes back, the server no longer has the request that Claude originally made, so the connector can't finish connecting.

In sign-up from your connector, part of signing in with Claude (a Beta Service), this symptom has two fixes, both in the service's session handling.

The first concerns the session cookie. If it is set to `SameSite=Strict`, change it to:

```
SameSite=Lax
```

The second concerns servers that reset the session at login. If the note-taking server does that, it must carry Claude's request over from the old session to the new one. The developer should check both, then retry from the connector's test page on claude.ai with **Test again**, which displays the **Continue with Claude** dialog box at each click.